Once onboarding details are saved, every later skill knows the business, according to what Claude tells a fictional owner in an example first session for Anthropic's Small Business plugin. The place where those details go is the Cowork session memory directory, beneath a specific Markdown heading:

```
## Business context
```

Writing to that location is listed among the pass criteria for smb-onboard, the plugin's setup skill.